**Q: New to multi-agent setups. When does handing work to a subagent make sense on the Claude API, and what's the catch?**

A subagent is a nested agent loop. It suits a self-contained, bulky step, such as scanning long build logs for the failing test: the subagent absorbs its own heavy tool results and hands one line back to the parent. It can optionally run on a cheaper model.

There are two catches. If the deciding model needs the intermediate context to judge well, skip the subagent, since only the short result comes back. The subagent also starts a fresh prompt prefix and shares no cache with the parent. For short loops without bulky accumulating results, a subagent is pure overhead.